# Design note: how Claude for M365 credentials are protected

This note describes what guards the sign-in credentials that the Claude for M365 add-in stores on a user's device, for administrators planning a deployment.

**No encryption by the add-in.** The add-in does not encrypt these credentials. For the copy in browser storage, the protective boundary is the operating system account. Another standard account on the same machine cannot read it, while an administrator account can. Disk encryption covers the device at rest, where the device uses it.

**Two ways a credential reaches a device.** In a deployment that signs in to a cloud provider, the credential is obtained on the device and used from that device. A gateway token or API key that an administrator issues centrally follows another path: it is distributed to every user's device. Handle it as a shared secret.

**Exports carry credentials.** An export of a user's add-in data copies local storage, so it holds credentials along with conversation text, and the export folder is itself a secret. Stripping out the local storage folder is not enough, because the export also contains the connector tokens from `claude-mcp-gateways`, the store that holds tokens for the connectors a user has authorized. The exported credentials do not spare anyone a login either: a rebuilt machine signs in again regardless.

**Sign-out has a narrow revocation scope.** Signing out requests revocation of the Claude account sign-in and of nothing else. The issuing services receive no revocation for connector tokens, for the tokens kept by Microsoft's sign-in library, for Vertex AI, Amazon Bedrock, or Foundry sign-ins, or for a gateway token or API key.